In the Spark plugin for Claude, permissions are set separately for every account and every shared inbox. Each one has its own access level, chosen from three options: read-only, triage or send. The user configures these levels in Spark Desktop > Settings > AI Agents. Spark is the Claude marketplace plugin that connects Claude to a user's email, calendars, meetings and contacts.